Priya runs the platform team at a logistics company. For months she has kept a hand-edited spreadsheet of the request ceilings that apply to her whole Claude Platform organization, and it keeps going stale. She wants a nightly Python job to fetch the values instead.

The Anthropic Python SDK covers this in its beta namespace. With `client` as the SDK client and `params` holding any request parameters, the call is:

```python
limits = client.beta.organization.rate_limits.list(**params)
```

It sends GET /v1/organizations/rate_limits and returns `SyncPageCursor[BetaOrganizationRateLimit]`, a page object whose items are of type `BetaOrganizationRateLimit`.

`list` is the only method on the organization-level rate limits resource. Priya's job can read the limits through `client.beta.organization.rate_limits`, but that resource has no `retrieve`, `update` or `delete` method, so the job can't change them there.